`autoContinueAtUsageLimit` is a Boolean key in Claude Code's `settings.json`, available from Claude Code v2.1.234. It defaults to `true`, which means that when a claude.ai usage limit stops your session, Claude Code waits in that open session and resumes the task by itself after the limit resets. Setting it to `false` stops Claude Code from starting the wait on its own. Even then, the usage-limit options menu lets you begin a wait manually.

```json
{
  "autoContinueAtUsageLimit": false
}
```